To get the best answers when Claude gathers information, state in the prompt what would count as having answered the question, and ask that findings be checked against more than one source. Claude's latest models (Anthropic's prompting guidance covers Claude 4.6 and later plus Claude Haiku 4.5) are effective at locating and combining material from multiple places. Anthropic's research advice names the first practice "provide clear success criteria" and the second "encourage source verification."